A wedding-planning service is about to launch a feature where couples upload venue photos and Claude suggests decor themes. The release manager's checklist asks one thing of each dependency: what is its status on the platforms the company might deploy to?

Claude's vision feature, which accepts images as input, has stable status on all seven platforms that support it:

1. Claude API
2. Claude Platform on AWS
3. Amazon Bedrock
4. Amazon Bedrock (bedrock-runtime)
5. Claude Models on Google Cloud (Anthropic managed)
6. Claude Models on Google Cloud (Google managed)
7. Microsoft Foundry

Stable does not mean identical everywhere. Both Bedrock platforms accept only base64 image sources, and their Messages API caps each image at 5 MB (base64-encoded) with a lower total request size. The Google managed offering is also base64-only and has a lower request size limit than the Claude API's. The checklist should record those conditions beside the status.